Three of the four current Claude models start at `medium` when a Claude API request gives no effort value: Claude Haiku 5.5, Claude Sonnet 5.6 and Claude Opus 5.6. The exception is Claude Fable 5.2, whose default is `high`. Effort guides how much these models choose to think, a behavior called adaptive thinking. All four have it, and on Fable 5.2, Opus 5.6 and Sonnet 5.6 it is always on.